Handling Zoom webhooks is illustrated by four official Zoom repositories, each aimed at a different task. Storing webhooks in PostgreSQL is the subject of `webhook-to-postgres`. Custom header auth together with webhook validation is shown in `zoom-webhook-verification-headers`. A listener written with Go/Fiber is available as `Go-Webhooks`, and receiving webhooks in Node.js is demonstrated by `webhook-sample`. The Zoom plugin in Anthropic's knowledge-work-plugins repository catalogues them in `community-repos.md`.